Before Claude Tag can read errors from Sentry, decide which Sentry projects Claude should be able to read, because the credential is scoped to those projects. Then open Sentry and go to Settings → Developer Settings → Internal Integrations. What you create there, and later supply to the Claude Tag Sentry connector, is an internal-integration token, not a user auth token.